**I've gone through the data and reporting tools in the Lumonic plugin for Claude. Does it also have anything for resources or skills, and what are those tools called?**

It has a pair of tools for each. In the Lumonic plugin, which connects Claude to permission-aware portfolio monitoring and reporting data, the resource tools are `resources_list` and `resources_read`, and the skill tools are `skills_list` and `skills_read`. Both pairs follow the same naming pattern: a plural noun, then `_list` for one tool and `_read` for the other. These four tools appear in Lumonic's Claude marketplace listing alongside the plugin's tools for namespaces, entities, dimensions, schemas, discovery, LX expressions, table views, Excel, teams, and reporting.